**`oidc.user_id_claim` in the Claude apps gateway**

`oidc.user_id_claim` is a Claude apps gateway setting that was added in Claude Code 2.1.312, released October 27, 2026. It lets the gateway identify people by an id_token claim other than `sub`, where a claim is one of the named fields in the token. Microsoft Entra ID's `oid` claim was the example given in the release notes for that version.